**How to bring Claude Tag into Slack**

Claude Tag lets teams work with Claude inside Slack. It is in beta on the Team and Enterprise plans. Once it is running, members tag @Claude in a channel to delegate a task and turn to other work, while Claude builds context from the channels it is in.

1. **Have the right person do the setup.** A Primary Owner or Owner is the one who grants Claude access to Slack channels.

2. **Decide which members get the surface.** Claude Tag is granted through Member Access, which is role-based, the same as for any other Claude surface.

3. **Choose channels one at a time.** Claude's access to Slack is selected channel by channel. This is a distinct choice from the role-based grant in step 2.

4. **Connect what Claude needs.** The Primary Owner or Owner connects Claude to the tools, data, and codebases they choose.

5. **Configure each channel fresh.** Claude Tag is channel-scoped, meaning its access attaches to a channel rather than to a person. It therefore inherits little from the per-member setup, and grants made earlier to individual members cannot cover it. Two things do still apply: model access settings and the role capability.

6. **Check for guests.** By default, Claude is blocked in channels where a guest is present. A guest channel would put people from outside the organization in front of Claude's channel-scoped access. That counts as a new kind of reach, so a decision about guest channels should go to the organization's risk owner.